`AnalyticsScienceMetrics` is an object in the Claude organization Analytics API. It holds activity metrics for Claude Science, scoped to a single user on a given day. That scope of one user and one day matches other product objects in the API, such as `AnalyticsCoworkMetrics` for Cowork and `AnalyticsDesignMetrics` for Claude Design.